The Tahoe Lead Removal Project used Claude for legal document analysis in the dispute over lead cables in Lake Tahoe. As Anthropic's case study describes it, Claude helped review complex and convoluted legal filings from both sides. The team could then understand the arguments and differences in opinion without having to draw its own conclusions and without being overly influenced by partisan writing.